The Claude Code Action documentation sync example is configured so that Claude can commit doc updates. Its job has write permissions for contents, pull requests and the ID token. The checkout step uses the pull request's head branch with `fetch-depth: 0`. The allowed tools cover reading, writing and editing files, plus git commands.

```yaml
permissions:
  contents: write
  pull-requests: write
  id-token: write
steps:
  - uses: actions/checkout@v6
    with:
      ref: ${{ github.event.pull_request.head.ref }}
      fetch-depth: 0
  - uses: anthropics/claude-code-action@v1
    with:
      claude_args: |
        --allowedTools "Read,Write,Edit,Bash(git:*)"
```